A single-shot `query()` in the TypeScript Claude Agent SDK throws after it yields an error result. A file checkpointing loop should therefore sit inside try/catch. If the failure was an error result, the loop already captured the session ID and checkpoint ID. Connection or process failures differ: they yield no result message.

```typescript
try {
  for await (const message of response) {
    if (message.type === "user" && message.uuid && !checkpointId) {
      checkpointId = message.uuid;
    }
    if ("session_id" in message && !sessionId) {
      sessionId = message.session_id;
    }
  }
} catch (error) {
  console.error(`Session ended with an error: ${error}`);
}
```